Recipe photos for a meal-kit company are resized by an agent built on `claude-opus-5-6`. One response arrives carrying three shell requests: create a directory, change into it, then convert images there. The developer's handler runs only the first and replies immediately, leaving the other two unanswered.

With the bash tool on the Claude API, a single response may hold several `tool_use` blocks, each naming a command for the application. The handler should execute them in the order they appear, all within one bash session, so that the directory change still applies when the conversion runs. It then gathers a `tool_result` block for every command and sends the whole set back in one `user` message, rather than one message per command.